**Reason codes: the vocabulary of Access Transparency**

Every Access Transparency event on the Compliance API Activity Feed states why Anthropic acted, in an enum field named `reason_code`. Access Transparency is the Claude Platform record of Anthropic personnel viewing customer content (`anthropic_access` events) and of Anthropic keeping content past the standard retention window (`cmek_preserve` events).

The set of values is closed, and it has four members. If Anthropic ever introduces another, it will update its Access Transparency documentation.

| `reason_code` | What happened to the content | Circumstance |
| --- | --- | --- |
| `safety_review` | Viewed | A usage-policy or safety investigation |
| `incident_response` | Viewed | Investigation of an incident affecting the customer's organization |
| `policy_violation_investigation` | Preserved | A Trust and Safety policy-violation investigation |
| `csae_report` | Preserved | Evidence for a child safety (CSAE) report |

The middle column splits the table in half. The first two codes describe a person looking at content. The last two describe content being held. `safety_review` and `policy_violation_investigation` are easy to confuse because both involve an investigation, yet the former means viewed and the latter means preserved.

Both event types hold the code in the same field, because a `cmek_preserve` event has exactly the fields of an `anthropic_access` event. Only `type` differs, so a single parser reads both. This excerpt comes from a preservation event:

```json
{
  "type": "cmek_preserve",
  "accessed_at": "2026-07-02T09:41:50.118764Z",
  "accessor_department": "Safeguards",
  "reason_code": "policy_violation_investigation"
}
```

One shared field changes its meaning with the type. On this event, `accessed_at` is the time the content was preserved, 09:41:50 on July 2, 2026.